**Three workflows at Balyasny Asset Management, before and after agents**

Charlie Flanagan, Chief AI Officer of the investment firm Balyasny Asset Management (BAM), told Anthropic in an interview published September 17, 2026 that "2026 is the year we moved from AI systems that do search to AI systems that do work." He credited the models and also the harnesses around them, such as Claude Code. A harness is the software surrounding a model, and Flanagan said harnesses let BAM hand an AI an outcome rather than a prompt and have it keep working until complete. He gave three examples.

| Workflow | Earlier approach | With agents | Human role |
|---|---|---|---|
| Merger-arbitrage deal analysis | Three to five days | Less than one day, with an agent run of approximately 30 minutes | Review before any material output is relied on |
| Recurring central-bank analysis | Roughly two days | Approximately 30 minutes | The economist retains review and judgment |
| Tax-loss harvesting analysis | A traditional approach | A more comprehensive result | Review by BAM's team |

The merger-arbitrage work begins when a deal is announced. Agents assemble the initial deal-analysis package: they estimate how likely the deal is to close and how long it will take, extract key economic and legal terms, identify conditions and milestones, and flag the areas that need investor judgment.

BAM's Chief Economist configured the central-bank workflow.

The tax-loss case was described in terms of comprehensiveness, with no time saving given. An agent on BAMAgent, the firm's internal agent platform, explored 90,000 database tables, located the relevant mutual fund holdings data and built its own weighting system. All figures are Flanagan's.